**Why delivering tool output later rarely disturbs earlier turns**

Adding to the tail of a conversation leaves the earlier part as it was. That property answers two worries about async tools in the Claude Messages API. For preserved thinking, the prefix check is passed, because no prior turn is rewritten. For prompt caching, what is cached usually stays intact, with exceptions such as an empty preceding response. Both running results and late results get the first guarantee, and the caching statement is about late results, which go last in `messages`.